`previous_mode` and `new_mode` on a Compliance API `claude_artifact_sharing_updated` activity report the artifact's read-axis sharing mode before and after the change. Their values are `owner`, `users`, `org` or `public`, where `public` means anyone on the internet. `previous_write_mode` and `new_write_mode` do the same for the write axis, which has three values: `owner`, `users` and `org`. All four fields are optional, nullable strings in results from GET `/v1/compliance/activities`.